An MCP server that was meant to use Anthropic's hosted client identity can be dropped by Claude Desktop on 3P over one omitted line. An `oauth` object that lists `authorizationServer` but states no mode is interpreted as Bring your own client, and that interpretation requires a `clientId` alongside the issuers. To get "Anthropic-hosted client identity (requires Claude.ai sign-in)", as the in-app configuration window names it, the `managedMcpServers` entry must explicitly contain `"mode": "hosted"`, which is the `oauth.mode` setting.